When a Claude Enterprise member finds usage paused until the new month starts or until a request for more is approved, the cause is a limit and not a service outage. No work is held in a queue to run later during that pause. This is what happens when a member hits their spend cap: Claude can't be used past that number until the monthly reset or an approved increase.